**Per-session git caching in Node.js for the Claude Code status line**

A Node.js script that feeds Claude Code's status line, the customizable bar at the bottom of the interface, can limit git calls to one round every 5 seconds by keeping results in a temp file. It reads `sessionId = data.session_id` from the JSON on stdin and forms the path with ``path.join(os.tmpdir(), `statusline-git-cache-${sessionId}`)``. Git runs again when `!fs.existsSync(CACHE_FILE)` is true or when `(Date.now() / 1000) - fs.statSync(CACHE_FILE).mtimeMs / 1000 > CACHE_MAX_AGE`. The function holding this logic is called `cacheIsStale`.